**Briefing for Approvers: Acceptance Criteria for an AI Agent**

In the agent playbook of Anthropic's forward deployed engineering (FDE) team, published December 7, 2026, acceptance criteria are everything that approvers will judge an agent on. They are designed in Step 05 and span six areas.

- **Accuracy targets** include how accuracy is measured, with sampling coverage and the approach to regression testing.
- **Critical errors** are a short list of mistakes, agreed with risk and compliance, that the agent must never make or that must always be caught.
- **Human-in-the-loop checkpoints** are guardrails on high-risk or irreversible actions.
- **Entitlements** state which systems and data the agent can read, which it can write to, and what stays human-only.
- **Interaction** describes how the agent is triggered, where users see its output, and how they escalate or override it.
- **Business metrics** are the leading and lagging measures and how each will be baselined.

Sorting risks into tiers allows a separate accuracy target for each tier.

**When approvers are involved.** The FDE team recommends that the teams who sign off agree to the criteria in writing before the build starts. Specific quality targets begin as a starting point, because what is achievable is often hard to know until real experiments have run on real data. After adjustment, the targets are locked before production testing, since a bar that keeps moving is a common reason for a delayed go-live. The bar is a gate, not a ceiling, and improvement can continue after launch.

**Reviews start earlier still.** The team suggests opening security and architecture reviews on day one, together with access requests and environment provisioning. Such items often depend on other teams and can outlast the build itself; in the team's experience, the readiness checklist holds most of a build's schedule risk.